Cleaning up an old setting for the background model

While reviewing an inherited dotfiles repository, Kenji finds a line that picks the small, quick model Claude Code uses for behind-the-scenes work. He wonders whether the line is still the right way to do it:

```bash
export ANTHROPIC_SMALL_FAST_MODEL='<model-id>'
```

That variable is deprecated in Claude Code. Its replacement is `ANTHROPIC_DEFAULT_HAIKU_MODEL`, which sets the model for background functionality and also the model behind the `haiku` alias, the short name for the fast Haiku model intended for simple tasks. Kenji renames the line:

```bash
export ANTHROPIC_DEFAULT_HAIKU_MODEL='<model-id>'
```

In place of `<model-id>` he puts a full model name, or the equivalent identifier for his API provider, such as a deployment name on Microsoft Foundry. The one variable covers both uses, so choosing `haiku` in `/model` gets the same model he named for background functionality.